Seasonal staff at a ski resort use Claude for quick questions, and the resort's systems lead wants to keep them off unified Claude, the experience that combines chat and Cowork. Her Claude Enterprise organization has passed its deprecation date for the separate chat and Cowork experience, a date given in the email sent to admins.

After that date, keeping a member whose role is "Custom" off unified Claude means removing Chat from all of that member's custom roles in Organization settings > Roles. The cost is high, because doing so removes their chat access entirely. If the staff still need their quick answers, she can leave Chat on and narrow what they can do, since custom roles can still limit connectors, scheduled tasks, Computer access, and Claude in Chrome.